**After three turns on `claude-opus-4-8` as a fallback, can I switch back to Claude Opus 5 without losing the reasoning from those turns?**

Generally you keep it. When a conversation returns to the model that you first requested (Claude Opus 5 here), that model reads two sets of thinking: its own and the thinking that the fallback model produced. There is one exception. Some model pairs work only on certain cloud platforms, and the Preserved thinking documentation lists those platforms, so check your pair and platform there first.

The opposite direction behaves differently: no permitted fallback model can read the thinking of the model that declined. The standing advice after a fallback is still to keep the conversation on the model that answered.